Jonas receives calendar changes at a callback URL, and now and then his scheduling agent sees a meeting's cancellation before its creation. He suspects a bug in the server.

The behavior matches the ordering rules of MCP Events, the Beta extension to the Model Context Protocol. It has three delivery modes. Poll (`events/poll`), where the client asks for new events, and push (`events/stream`), where the server delivers on a long-lived request, both keep events in order within a subscription. Webhook (`events/subscribe`), where the server POSTs to an `https` callback URL, offers only best-effort ordering.

On webhook, Jonas should order events by the `timestamp` field that each occurrence carries, not by arrival. If in-order arrival matters more to him, and the event type lists poll or push among its `delivery` modes, his client can override the mode for that subscription.